**Which Gmail Connector Tool Fits the Task? A Decision Guide**

The Gmail connector in the Claude marketplace on claude.com connects Gmail to Claude for drafting replies, summarizing threads and searching the inbox. Beyond reading mail, it supplies tools (named operations that Claude can use) for composing, organizing and clearing it. This guide sorts those tools by the goal their names point to.

**Is the goal to write or send something?** Drafts are covered by `create_draft` and `list_drafts`. Responding to or passing along existing mail corresponds to `reply` and `forward`, and `send_message` is the tool named for sending.

**Is the goal to organize mail with labels?** To work on the set of labels, look to `create_label`, `delete_label` and `list_labels`. To attach a label, the connector has `label_message` and `label_thread`, and to take one off it has `unlabel_message` and `unlabel_thread`. Two further label tools are `apply_sensitive_message_label` and `apply_sensitive_thread_label`.

**Is the goal to work with filters?** The filter tools are `create_filter` and `list_filters`.

**Is the mail spam?** A single message corresponds to `mark_message_spam` and a whole thread, meaning a full conversation, to `mark_thread_spam`. The connector also includes `unmark_message_spam`.

**Should the mail go to the trash?** The choice is between `trash_message` and `trash_thread`, depending on whether one email or the conversation is meant.

A single request can span several of these groups. Someone who wants a response drafted, the conversation labeled and a junk email marked is asking for work that corresponds to `create_draft`, `label_thread` and `mark_message_spam`, all within the one Gmail connector.